A billing account in Claude for Government is the pool of credits and seats that funds an organization, which is a workspace of users within an agency's tenant. Each organization is linked to exactly one billing account. The link is not exclusive in the other direction: several organizations can share a single billing account and take their credits and seats from it.